A game studio's build agent swaps its tool list by phase. Once the asset bake finishes, the developer drops `bake_assets` from `tools`, and the next request fails with a 400 error.

The bake ran through async tools on the Claude Messages API. The application answered the call with a `tool_result` whose `status` was `"running"` and sent the outcome later in a second block. A tool used this way must keep its definition in every later request of the conversation, even after the call has ended. A request that omits the definition returns a 400 error.

The fix is to leave `bake_assets` in `tools` for the rest of that conversation. If Claude should stop calling it, the definition still stays, and a `tool_removal` block can withdraw the tool on models with mid-conversation tool changes, which are in beta.